**Q: My agent's answers seem to get worse after it finishes one step and carries all that leftover material into the next. Is there a name for that, and a fix?**

Anthropic's article "Building multi-agent systems: When and how to use them" (January 23, 2026) calls it context pollution. It occurs when an agent's context accumulates information from one subtask that is irrelevant to subsequent subtasks. The reason it matters, Anthropic explains, is that large language models have finite context windows and response quality can degrade as context grows. The remedy the article describes is subagents, which are separate LLM instances handling specific subtasks. They provide isolation: each one operates in its own clean context, focused on its specific task.